**A blog post listed caching, batching and a smaller model as the fixes for Claude API bills. Which one should my team start on?**

Profile first, because the shape of your workload decides which levers pay, and a list of available levers can't tell you that. Find where the tokens go, either by measuring with the Usage and Cost Analytics API when your organization has access or by estimating from the request-building code. A profile might show a low cache hit rate, little batch traffic, or spend that leans toward output, and each points to different work. Size the effort to the spend of the project you're optimizing. Those reports cover the whole organization, and its blended total may be dominated by traffic that isn't yours.